**Q: I inherited some 2024 code that calls the Claude API with a half-written assistant message at the end of the messages list and a tiny `max_tokens`. What was the author trying to do?**

The author was combining two techniques described in a reference answer in the Claude Cookbook's guide on retrieval augmented generation, published in July 2024 and written for Claude 3-era models. The half-written assistant message is a prefill: the developer wrote part of Claude's response in advance, as an assistant message in the messages list, to guide what the model said. The small `max_tokens` value limits the length of the output, which produces a short response. The prefill guidance describes Claude 3-era models as of July 2024, so treat it as a statement about those models.